**Q: New to Claude Code. I keep asking it to do the same "check the app still runs" job on every task. Is there something built for that?**

Yes, a subagent fits that job. A subagent in Claude Code is a scoped helper that runs inside a single session. It has its own context window, separate from the main conversation, and its own tool limits, which restrict what it may touch. Subagents suit jobs that recur across multiple tasks, and verifying that the app runs as expected is a typical one. A subagent is not a second Claude Code instance on a separate task; that would be a parallel session. It serves the session it runs in and handles one bounded job within that session's task.